An unnamed object type nested under `params` marks the older way that the Model Context Protocol (MCP) specification described requests, with the whole parameter structure spelled out inside the method definition. The following TypeScript interface shows it for `tools/call`:

```ts
export interface CallToolRequest extends Request {
  method: "tools/call";
  params: {
    name: string;
    arguments?: { [key: string]: unknown };
  };
}
```

This is the inline definition approach, and the proposal that replaced it with references to named schemas was SEP-1319, dated 2025-08-08 and now Final.